An engineering manager, Dolores, asks two new hires to study the Model Context Protocol (MCP) during onboarding. She had planned to write her own review questions and track who finished in a spreadsheet, and she wonders whether existing training already includes a check of understanding and a marker for finishing.

The Claude Academy course "Model Context Protocol: Advanced Topics" includes both. Its final section, "Assessment and next steps", contains a quiz titled "Assessment on MCP concepts" and a completion badge. That section comes after the course's two teaching sections, "Core MCP features" and "Transports and communication". Dolores can assign the course at academy.claude.com, have the new hires work through those two sections, and direct them to the "Assessment on MCP concepts" quiz and the completion badge at the end.